**Upgrade checklist for Claude Code 2.1.318**

These items in Claude Code 2.1.318 alter or remove earlier behavior.

- [ ] **IDE extension.** Starting Claude Code in an IDE terminal no longer installs or updates the IDE extension. Run `/ide` from an outside terminal, or use the editor's extensions view.

- [ ] **Log-parsing scripts for the self-hosted runner.** Search scripts for `retryable=true:` and `retryable=false:` and update any that match them. The orchestrator's `nack session=…` line now finishes its fields with `reason=…` after `retryable=…`. The `ok session=…` line has `reason=…` after `jti=…` and prints on stdout at every log level, where before it was debug only and went to stderr.

- [ ] **Old conversations.** Version 2.1.288 had a fix that kept the model's earlier thinking when a conversation started on 2.1.286 or earlier was resumed. Version 2.1.318 removed that fix, so the thinking can now be dropped.

- [ ] **New agents from `/claude-api managed-agents-onboard`.** The default permission policy is `auto` ("Judge risky actions"), as in the Claude Console. It covers a new agent's built-in tools and a quickstart template's MCP tools. Saying "run without asking" opts out.

- [ ] **Ctrl+C in `/permissions`.** The views for rule details, built-in rules and delete confirmation use the standard dialog. A double Ctrl+C there backs out or cancels, where it used to quit.